**Letting gateways share one cached MCP list among users**

Some Model Context Protocol (MCP) servers return the same tools, prompts or resource templates no matter who asks. Because nothing in such a response is specific to a user, it can be kept by a client, a shared gateway or a caching proxy and handed to anyone. A server signals this by setting the `cacheScope` field, which governs who may cache a result, to `"public"`. The value was defined in SEP-2549 (created 2026-04-09, status Final), a proposal now kept as a historical record of the design.